**Q: My Claude app does a big multi-part job, and I'd like to check or transform intermediate results before moving on. Which pattern fits?**

A chaining workflow is a good fit. It breaks the large job into smaller subtasks handled in sequence across multiple focused requests, and it is particularly useful when you want to process or validate outputs between steps. That in-between work can be non-LLM processing, done without a language model.

The same pattern helps when you need to maintain focus on specific aspects of a larger task. In a social media video tool, for instance, Claude selects a topic, researches it and writes a script in three separate steps, so each request concentrates on one part and each output is available before the next step begins.